**Everyone here already logs in through Okta. Can Claude Desktop use that to fetch config from our bootstrap server?**

Yes, choose the separate identity provider (PKCE) mode. It is meant for organizations whose users sign in through an existing OIDC provider: Okta, Microsoft Entra ID, Ping, or another provider, as long as it doesn't require a client secret.

In this mode Claude Desktop runs an OAuth authorization-code grant with PKCE in the system browser, then presents the resulting bearer token to your bootstrap server, the endpoint you host that returns each user's configuration. To select the mode, set two MDM keys: `bootstrapUrl`, which points at your server, and `bootstrapOidc`, which holds the identity provider parameters.